**`ZoomVideoSDKVideoStatus`, `ZoomVideoSDKAudioStatus` and `VideoSourceCapability`**

`ZoomVideoSDKVideoStatus` is a struct in the Zoom Video SDK for Linux with two bools, `isOn` and `hasSource`. Its audio counterpart, `ZoomVideoSDKAudioStatus`, has the bools `isMuted` and `isAudioConnected` plus `audioType`, of type `ZoomVideoSDKAudioType`. A third struct, `VideoSourceCapability`, holds the unsigned integers `width`, `height` and `frame`, and `frame` is the FPS.

```cpp
struct ZoomVideoSDKVideoStatus {
    bool isOn;
    bool hasSource;
};

struct ZoomVideoSDKAudioStatus {
    bool isMuted;
    bool isAudioConnected;
    ZoomVideoSDKAudioType audioType;
};
```